**A teammate is sold on Claude Code and now wants to get really good at it. Do I need to write training material?**

You don't. The Claude Code champion kit describes a champion, the colleague who promotes the tool within a team, as the warm introduction and not the onboarding program. Once someone has moved from wondering whether to try Claude Code to asking how to become effective with it, send them to the official Quickstart (code.claude.com/docs/en/quickstart) and Common workflows (code.claude.com/docs/en/common-workflows) pages. Both have short sections on features that are useful but hard to find by exploring alone.